**Post-incident review: a morning digest that stopped on self-hosted Claude Managed Agents**

*Setup.* A team ran a scheduled deployment (a schedule that starts sessions) on its self-hosted Claude Managed Agents server. Each session read a few web pages with `web_fetch` and posted a summary through an MCP server.

*First symptom.* No session started one morning. The runs showed an error, and the deployment was paused because the MCP server's host had been blocked. The server does the same when an environment, a vault or another resource that the deployment uses is archived or missing. The engineer who had created the deployment fixed the error and unpaused it, since that step belongs to the creator.

*Second symptom.* During cleanup, a colleague archived the agent, thinking it unused. The server responded by archiving the scheduled deployment too. The team created another scheduled deployment with an active agent.

*Third symptom.* The new deployment was active, yet its runs reported an error. Waiting would not have helped: an active deployment stays on schedule, and each run fails until someone fixes what the runs report. The team fixed it.

*Fourth symptom.* In a test session that the team's client started, `web_fetch` rejected one address with `url_not_in_prior_context`. The tool accepts URLs from certain sources only, so the client now sends the address in a user message. One page still failed because it redirected to another site, and sending the final URL resolved it.

*Actions.* Check a deployment's runs and state before changing anything, and look for scheduled deployments that use an agent before archiving it.